**Help desk FAQ: "The gateway policy changed, but my Claude Desktop didn't"**

These answers cover Claude Desktop installs that get their configuration from a Claude apps gateway, where admins set Claude Desktop options in a policy's `desktop` block.

**The admin redeployed the gateway an hour ago. Why do I still have the old settings?**
Most settings apply only when Claude Desktop next starts, since that is when it fetches its configuration, called the bootstrap response. If the app was closed, the change applies at the next start. If it was open, it checks for a change every 10 minutes by default and picks up just a few settings without restarting.

**What is the Relaunch Claude Desktop card in my sidebar?**
It means a changed setting, such as `skillCreationEnabled`, needs a restart. You keep the previous configuration until you restart the app.

**What if I ignore the card?**
After 24 hours by default, Claude Desktop shows a restart dialog, and it restarts on its own once you have been inactive for 2 minutes.

**I restarted, and the plugin tool policy still isn't enforced. Why?**
Check the app version. Releases before 1.15200.0 ignore the array form of `orgPluginSettings` that the gateway serves, and they enforce no plugin tool policy. Update Claude Desktop.

**The policy says `microsoftAuthBroker: required`, but my app acts as if it were disabled. Why?**
A Claude Desktop release that predates the `required` value reads it as `disabled`, and restarting doesn't change that. Admins should set `required` only after every member's Claude Desktop supports it, on a gateway server running Claude Code v2.1.281 or later.